# Onboarding memo for support analysts

Welcome to the support rotation. Your account has `roles/claude.viewer` (Claude Viewer) on the Google Cloud project where we run Claude Models on Google Cloud (Anthropic managed). This role holds every `get` and `list` IAM permission on workspace resources. Here is how to use it on a ticket.

**Find the conversation.** Call `GET /v1/sessions` to list sessions. That route uses `sessions.list`.

**Read what happened.** `sessions.get` opens the session, its events, its resources and its threads, including each thread's events and stream. To follow the event stream, use `GET /v1/sessions/{session_id}/events/stream`. Your access is broad: a Viewer can read every session's full event history, not only the one on your ticket.

**Check the agent.** `GET /v1/agents` uses `agents.list`. For one agent, `agents.get` authorizes `GET /v1/agents/{agent_id}` and `GET /v1/agents/{agent_id}/versions`. All three predefined roles (Viewer, User and Admin) have these two permissions.

**Confirm that a credential exists.** With `vaults.get` you can call `GET /v1/vaults/{vault_id}/credentials` for the list and `GET /v1/vaults/{vault_id}/credentials/{credential_id}` for one entry. You will not see secrets, because the service never returns a credential's secret fields.

**Know when to escalate.** You cannot reproduce a problem by starting a session, and you cannot remove one. `POST /v1/sessions` needs `sessions.create`, and `DELETE /v1/sessions/{session_id}` needs `sessions.delete`. Only `roles/claude.user` and `roles/claude.admin` include them, so hand those requests to an engineer who has one of those roles. An HTTP 403 on either route is the expected result for your account.